A freelance web developer asks Claude Code to adjust some configuration files for her project, and a permission prompt appears with an option concerning the `.claude` folder. She hesitates, unsure which files the choice covers and how long the approval lasts.

Claude Code 2.1.265, released September 8, 2026, updated the wording of this permission option so that it says what it actually allows. The option permits editing files in the project's `.claude` folder (or in `~/.claude`), and the permission lasts for the session. The release changed the description to match the existing scope. She can pick the option if she is comfortable with Claude editing files in that folder until the session ends.